Priya, a mobile developer, has spent the morning debugging a build with Claude Code on her office workstation. On the train she opens the same session on another device to recall what was decided, and the start of the conversation is missing.

She is using Remote Control, the Claude Code feature that shows a session running on one computer on her other devices. It can display either of these notices:

```
Remote Control doesn’t show this conversation’s earlier messages on your other devices
Earlier messages aren’t shown here because
```

The second notice continues with a reason. Both have the same remedy: read the earlier messages on the computer that runs the session. For Priya, that means going back to the office workstation, where the session is running, and reviewing the morning's discussion there.